Removing a resource block from a configuration doesn't strip its protection in the Anthropic Terraform provider, unlike what happens with `lifecycle { prevent_destroy = true }`. The provider takes the setting from state, where it remains after the block is gone. That also explains why turning the guard off and destroying the resource can't share one apply: the off value has to reach state in an earlier apply. The setting to change in that first apply is `deletion_protection`:

```hcl
deletion_protection = false
```